# Worked example: resyncing a design system after standalone Claude Design closed

Dana maintains a React component library that Claude Code's `/design-sync` command used to sync to standalone Claude Design at claude.ai/design. That product has closed, so she needs to point the command at the Design System artifact that the design system moved to. Her colleague Raj owns the design system.

She opens the **Design systems** settings at claude.ai/settings/design-systems and finds the entry tagged **Standalone**. A missing entry would call for the same response. As a non-owner, she asks Raj for the artifact's link. It has not moved yet, so she sends him the move guide (support.claude.com/en/articles/17440474-move-from-standalone-claude-design-to-claude). Had she been the owner, she would have checked whether and how she could move it, then looked in the settings again.

Raj completes the move and sends the link. Syncing to an existing artifact has two conditions: Dana must be its owner or an editor, and the artifact must have no public link. Raj, as owner, can fix both, and he makes her an editor.

Dana runs the command in the repository:

```text
/design-sync
```

Claude asks where to sync, and she answers with the artifact's link. Claude then shows the link and the files it would replace or remove. This sync's changes to the artifact can't be undone, and Dana is unsure whether anyone needs the current versions, so she declines. She opens the artifact and selects **Duplicate** in the title menu to keep a backup. If that option had been unavailable, she would have asked Raj to duplicate it. With the copy saved, she runs `/design-sync` again and confirms.